**`ant apply` in CI**

`ant apply`, the Anthropic CLI's sync command for Managed Agents files, runs in CI from the directory holding `claude-lock.json`, its record of resource IDs. That is normally the repo root. Name the resource directories the project has instead of `.`.

```sh
ant apply --dry-run agents environments   # pull requests
ant apply --yes agents environments       # push to the default branch only
```

On the default branch the merge serves as the approval. Commit `claude-lock.json` after applying.